To get a bug report to Anthropic when the Claude Code VS Code extension is running on a third-party provider or without Anthropic credentials, you deliver it by hand. Either attach it to a support request or send it to your Anthropic account representative. The file to hand over is the local archive that Claude Code v2.1.284 or later writes when you submit the report, located under `~/.claude/feedback-bundles/`. Claude Code itself sends nothing in this setup.